**I closed Claude Code yesterday while a report export was running as an MCP task. Any chance I can still get it?**

Possibly. Return interactively to the session that has the task, with `claude --resume`, `claude --continue` or `/resume`. This applies to a session that isn't running in the background. After the MCP server connects, Claude Code starts following the task again. If the export finished while you were away, Claude gets the result, provided the server still knows about the task. Leave the server's name and connection settings as they were. Note that a stdio server's process stops when Claude Code exits, so check its documentation on whether tasks continue after that.